**Stale "still running" text beside a final outcome**

Claude can call its `wait` tool and skip reporting an outcome when one `tool_result` block says both that a job is still running and how it ended. The Claude API permits such a merged block. It becomes tempting when an application omitted Claude's response from `messages` and an async tool call finished with its opening result still in the last `user` message. Drop the old text and keep the identifier, as in `Job 12: 227 passed, 1 failed: test_login`. The block being replaced is the call's first running result.